`label=cma-server.project=cma-server` is the filter that selects the session volumes of a self-hosted Claude Managed Agents Compose stack (development only) for deletion. It appears in the second of two commands that permanently erase agents, sessions and their files; the first command deletes the database.

```bash
docker compose down --remove-orphans -v
docker volume rm $(docker volume ls -q --filter label=cma-server.project=cma-server)
```

If you chose your own Compose project name, export it as `COMPOSE_PROJECT_NAME` and write it after `project=` in place of `cma-server`. Skipping that can delete data that belongs to another stack.